`client.files` is the Files resource of the Anthropic Python SDK. Its `upload(**params)` method sends POST `/v1/files` and returns `FileMetadata`. Its `list(**params)` method sends GET `/v1/files` and returns `SyncPageCursor[FileMetadata]`. Its `delete(file_id)` method sends DELETE `/v1/files/{file_id}` and returns a `DeletedFile`.

```python
meta = client.files.upload(**params)    # FileMetadata
page = client.files.list(**params)      # SyncPageCursor[FileMetadata]
deleted = client.files.delete(file_id)  # DeletedFile
```